**When approved calls skip the `canUseTool` callback**

Certain configurations of a TypeScript Claude Agent SDK app let tool calls be approved before the `canUseTool` callback has a chance to see them. The app reports this with a message whose text identifies the option responsible, printed as the warning `CLAUDE_SDK_CAN_USE_TOOL_SHADOWED`. A developer whose callback is already getting all the calls they care to inspect can keep the configuration unchanged.